**Where Microsoft 365 tokens are obtained and kept**

For Claude Desktop on third-party inference, the place where Microsoft 365 tokens are handled reveals which connector is in use. When tokens are acquired and stored on the user's own device, the deployment is using the local connector that comes with the app. When an on-behalf-of exchange happens server-side, within Anthropic's infrastructure, the deployment is using the remote connector that Anthropic hosts.